`--no-mention` and `--allow` are the two flags accepted by `/imessage:access group add`, the command that enables a group chat in the Claude Code iMessage plugin. With `--no-mention`, every message in the group is processed. With `--allow addr1,addr2`, only the listed members can trigger the assistant.

```
/imessage:access group add "iMessage;+;chat123456789012345678" --no-mention
/imessage:access group add "iMessage;+;chat123456789012345678" --allow +15551234567,friend@icloud.com
```